Streaming changes the moment at which a person can begin reading a Claude API response. The starting point becomes the first visible output, where a non-streamed request makes the reader wait for the last. It is therefore a lever for user-facing requests, and it shortens how long the wait feels more than how long it is. One limit applies: when the model thinks before answering, the stream can still open with seconds of nothing, a phase controlled by the `display` field on the thinking configuration.